**I'm writing a small job that picks up Safety Case files from our Enterprise Frontier Safeguards bucket. What prefix should it look under?**

Use your Anthropic organization ID as the top-level folder. With Enterprise Frontier Safeguards (EFS, in beta), customer-owned storage is a bucket in your own cloud account, and the Safety Case files that your team reviews sit in a folder named after that organization ID. Typical paths look like this:

```
<organization ID>/review-cases/<id>.json
<organization ID>/review-responses/<case_id>.json
```

So a job that reads cases should point at `<organization ID>/review-cases/`, and response files belong in `<organization ID>/review-responses/`, named by case ID. The folder name is the organization's ID, not a workspace ID or the bucket name.